PitchBook Premium, PitchBook's listing in the Claude marketplace, names 23 tools. Every tool name starts with the prefix `pitchbook_`. Three of them are search and profile tools:

```
pitchbook_search
pitchbook_get_profile
pitchbook_search_document_titles
```

Of the 23 entries, `pitchbook_search` comes first, `pitchbook_get_profile` comes second, and `pitchbook_search_document_titles` closes the list.